Aiko, a freelancer building a study planner, wants Claude to send her server one list of actions, but she is unsure how to describe that list so every entry says which function to run and with what inputs. The Claude Academy course "Claude with Google Cloud's Vertex AI" answers with a batch tool, a tool that accepts other tool calls. Its Python schema defines how Claude should structure such a request:

```python
batch_tool_schema = {
    "name": "batch_tool",
    "description": "Invoke multiple other tool calls simultaneously",
    "input_schema": {
        "type": "object",
        "properties": {
            "invocations": {
                "type": "array",
                "description": "The tool calls to invoke",
                "items": {
                    "type": "object",
                    "properties": {
                        "name": {
                            "type": "string",
                            "description": "The name of the tool to invoke"
                        },
                        "arguments": {
                            "type": "object",
                            "description": "The arguments to pass to the tool"
                        }
                    }
                }
            }
        }
    }
}
```

The tool is called `batch_tool`, and its one property is the `invocations` array. Each item carries a `name` string identifying the tool and an `arguments` object holding that tool's inputs.